The technical co-founder of a small language-tutoring startup has just added a payments add-on to Claude. Before writing any billing code, he wants three answers: whether his login details are accepted, whether the link to the server works, and which environment he is currently pointed at.

The add-on is the PayPal plugin for Claude from the claude.com plugin marketplace, and one of its slash commands covers all three:

```
/setup
```

The plugin's listing describes `/setup` as the command that configures the PayPal plugin. It verifies credentials, tests the MCP (Model Context Protocol) server connection and shows the active environment. The connection test matters because the plugin works through PayPal's APIs and MCP server. If he also needs information on sandbox setup, credentials and developer dashboard resources, the plugin's separate `/sandbox` command shows those.